Monitoring data from the organization's Office agents stopped showing up in a site reliability engineer's collector. He suspects that someone switched the export protocol, and his only lead is a teammate's memory of the old setting.

The Claude Compliance API lists changes to the Office agents OpenTelemetry monitoring export settings under the activity type `org_office_agents_otlp_settings_updated`. He can request only those activities:

```
GET /v1/compliance/activities?activity_types[]=org_office_agents_otlp_settings_updated
```

Each activity can carry a `previous_otlp_protocol` string alongside `new_otlp_protocol`, so he can read the pair side by side and see whether the protocol differs. Both fields are optional and nullable, which means his code has to cope with a missing or null value in either. A page can hold fewer than `limit` activities while `has_more` is `true`, so he keeps paging until `has_more` is `false`.